**A concierge bot overlooks some of its own handovers**

A hotel group's guest concierge keeps each stay in a message thread on the Claude API (beta header `message-threads-2026-08-12`) with threshold compaction (`compact-2026-01-12`), which summarizes the conversation at a token trigger. Its Python code branches on `stop_reason == "compaction"`, and occasionally a response that stopped at the trigger slips past that branch.

When safeguards block the summary, the API still stops and returns a `compaction` block, but `stop_reason` is `"refusal"`. The dependable signal is the block itself:

```python
block = next((b for b in response.content if b.type == "compaction"), None)
```

If a block is found, check whether its `content` is `null` before doing anything else. The same lookup belongs in code that trims history to the block plus the last three messages: find the block directly instead of relying on `stop_reason`.